**Question:** Two engineers, one Claude migration, tight deadline. Can one of us polish the prompt while the other is still comparing models?

**Answer:** The prompt work would probably be wasted. Prompt wins do not transfer across models: measured gains of +30 points and +15 points on two model families were each specific to the model they were found on. If your colleague settles on a different Claude model than the one you tuned against, you cannot count on your improvement following it. An eval-driven cost-reduction search therefore freezes the model first and only then hillclimbs the prompt, that is, iterates on edits scored by the eval. Those figures come from representative benchmark evals, so re-measure on your own.